Mei Ling builds software for a small museum and wants her app to add a new entry about an exhibit and later show the entries it has added. Her first draft of the code pointed at a top-level path for entries, and she is unsure whether that is the right shape.

The Claude Memory Stores beta API nests memories under a memory store. A memory is reached through the store it belongs to, so the path carries a `memory_store_id` before the word `memories`:

```
POST /v1/memory_stores/{memory_store_id}/memories
GET /v1/memory_stores/{memory_store_id}/memories
```

POST on this path creates a memory, and GET on it lists memories. For Mei Ling this means that her app must hold the ID of a memory store before it can make either call, and that ID goes in place of `{memory_store_id}`.